"Can I tell finance we'll save 87%?" asks the developer of a customer-support drafting tool, who plans to move from Claude Sonnet 5 to Claude Sonnet 5.5 on the Claude API. That number is real, but it comes from coding tasks: on Anthropic's SWE-bench Pro subset, at default effort, Claude Sonnet 5.5 cost 87% less per solved task than Claude Sonnet 5 and scored about 10 points higher. For most work, the saving is up to 30%.

The Opus family shows the same gap. Going from Claude Opus 5 to Claude Opus 5.5 saved 78% per solved task on that subset and 40% on typical workloads.

Because the size of an upgrade's saving depends on the work, the developer should run both models on the tool's own support tickets and report the measured difference in cost per completed task.